Picture a Claude API feature whose whole output is a trivial, few-word reply. If a tool is wired into it, Claude has to ask for the operation and wait for the result before answering, which is one additional round trip at the very least. The waiting can outweigh the task itself. That delay is tool-calling latency, and where it would dominate a lightweight job, the better design skips tools.